**Q: Agent memory is a black box that only the model can see. So my backend can't touch it, correct?**

That's mistaken for Claude Managed Agents. A memory store, once attached to a session, is mounted as a directory at `/mnt/memory/{store-name}` in the agent's environment. Everything the agent writes to that mount is a regular memory document, and your application can read, edit, or delete it through the API. Your code has full read and write access to the same files that the agent works with.

Reading them in the Python SDK starts with a list call, where `store` is your memory store:

```python
page = client.beta.memory_stores.memories.list(store.id, view="full")
```

Memory stores are part of the Managed Agents public beta, and the API may change before general availability.